**The "Not executed" result in browser use batches**

`Not executed: an earlier action in this turn failed.` is the content returned for calls skipped in a batch, meaning several member tool calls in one turn, of the Claude API's browser use tool (`browser_toolset_20260801`). If a `left_click` fails on a stale element reference, the `type` and `key` calls after it each get a separate `tool_result` of this form:

```json
{
  "type": "tool_result",
  "tool_use_id": "toolu_01FkP8rTz6uYh2mNq4LsXw7v",
  "toolset_name": "browser",
  "is_error": true,
  "content": "Not executed: an earlier action in this turn failed."
}
```